**Start new tasks in "Automatically approve" mode**, when turned off, keeps "Manually approve" as the default mode in Claude Cowork for a Team or Enterprise organization. The setting has limits. Users who have already picked a mode keep their choice, and scheduled tasks aren't affected. Members can also switch modes within any session. The setting lives in **Organization settings > Capabilities**.